**`GET /v1/compliance/organizations/{organization_id}/settings`**

This path is the Claude Compliance API endpoint titled "Get effective organization settings". It retrieves the effective settings for an organization, meaning the resolved settings in force for that organization when the request is read. The `{organization_id}` segment of the path names the organization being queried, and the HTTP method is GET.

```
GET /v1/compliance/organizations/{organization_id}/settings
```

The response is a `SettingRetrieveResponse` object.